**`count_image_tokens` and the search built on it (Python)**

`count_image_tokens`, from Anthropic's reference resize code for Claude, charges one visual token per 28x28 patch. `resized_size` accepts a candidate size only when both sides, rounded up to a multiple of 28, are within `max_edge` and the count is within `max_tokens`. A portrait image has its width and height swapped. The long edge is then binary-searched, with the short edge derived from the aspect ratio and never below 1.

```python
import math


def count_image_tokens(width: int, height: int) -> int:
    return math.ceil(width / 28) * math.ceil(height / 28)


def resized_size(
    width: int,
    height: int,
    max_edge: int = 1568,
    max_tokens: int = 1568,
) -> tuple[int, int]:
    def fits(w: int, h: int) -> bool:
        return (
            math.ceil(w / 28) * 28 <= max_edge
            and math.ceil(h / 28) * 28 <= max_edge
            and count_image_tokens(w, h) <= max_tokens
        )

    if fits(width, height):
        return (width, height)
    if height > width:
        resized_h, resized_w = resized_size(height, width, max_edge, max_tokens)
        return (resized_w, resized_h)

    aspect_ratio = width / height
    lo, hi = 1, width
    while lo + 1 < hi:
        mid = (lo + hi) // 2
        if fits(mid, max(round(mid / aspect_ratio), 1)):
            lo = mid
        else:
            hi = mid
    return (lo, max(round(lo / aspect_ratio), 1))
```